A bike-share operator has Claude prepare the monthly station-rebalancing file. The instructions are one dense paragraph, with the check on dock counts mentioned in passing halfway through, and some months the file goes out unchecked.

These instructions belong to an Agent Skill, a `SKILL.md` file with optional supporting files that Claude reads when the Skill is relevant. Complex operations in a Skill should be broken into clear, sequential steps, because clear steps prevent Claude from skipping critical validation. The paragraph could be rewritten like this:

```markdown
## Rebalancing workflow

**Step 1: Read the trip totals**
Review the totals for each station.

**Step 2: Draft the rebalancing file**
Assign bikes to stations.

**Step 3: Validate dock counts**
Fix any errors before continuing.

**Step 4: Save the final file**
```

Validation now has its own numbered place in the sequence, ahead of saving, with an explicit instruction to fix errors first.